**Stopping clearing from erasing an agent's memory operations**

An agent on the Claude API that uses both the memory tool and tool-result clearing runs a specific risk. Memory reads and writes are tool calls, so clearing can remove them from context, and the agent may then lose track of what it has just saved. The fix, which the memory tool docs explicitly recommend for this combination, is to exempt the memory tool. Add the `exclude_tools` field to the `clear_tool_uses_20250919` edit inside `context_management`, shown here in Python:

```python
"exclude_tools": ["memory"],
```